**Design review: a "Connect your Claude billing" flow**

A team proposed an integration with Linked billing, the Claude Platform OAuth feature under which a customer's Claude organization pays for an app's usage. The reviewer left these comments on four assumptions in the proposal.

*"We'll pass `login_hint` with the work email, or `prompt=select_account`, to force the right account."*
These OpenID Connect parameters have no effect on the account that the approval page uses, and the app gets no say in it. Tell users to check the account displayed on the page and switch there if, for example, a personal one is active. Mention that they may be asked to sign in again.

*"Anthropic will show a success screen, so we can skip ours."*
There is none. Clicking **Link and authorize** sends the browser directly back to the app, so any on-screen success message has to come from us.

*"We'll treat `access_denied` as the user cancelling."*
A click on **Cancel** does produce it, with no connection made, but it isn't the only trigger. Word the message so that it doesn't presume a cancellation.

*"Every Claude API call needs the beta header, and the interface is stable."*
The header `user-profiles-billing-2026-10-01` is required only on requests that include `billing_policy`. As for stability, Claude Platform OAuth is a Beta Service: prerelease software governed by our agreement with Anthropic (the Commercial Terms of Service, for example) and the Service Specific Terms. Its endpoints, parameters and behavior can change during the beta, and it might not suit production use. Record that as a launch risk.